**Can the SDK tool runner summarize my conversation for me, or do I have to build that request by hand?**

The runner can send it. On-demand compaction, a beta Claude API feature, has Claude return a summary block that stands in for the earlier messages. When your code decides the history is long enough, call `compact_before_next_turn()` on the Python runner. The method is `compact_before_next_turn` in Ruby, `compactBeforeNextTurn()` in TypeScript, Java and PHP, and `CompactBeforeNextTurn()` in C# and Go.

The runner waits until the current turn and its tool calls have finished. It then sends the compaction request and swaps its history for the message that comes back. One step stays with you: include the `compact-2026-09-04` beta when you create the runner, since the runner won't add it on its own.